Olu handles marketing operations at a retailer and keeps an inventory of every add-on that colleagues use with Claude. A media buyer has asked for Dun & Bradstreet's audience plugin, and Olu needs the exact names of the tools it brings.

The Claude marketplace listing for D&B Digital Audiences, the plugin for discovering and exploring audience segments within Claude, shows five tools:

```
atportal_taxonomy_search_request
atportal_taxonomy_search_status
atportal_taxonomy_search_download
atportal_taxonomy_search_download_status
atportal_user_profile
```

All five names begin with `atportal_`. Four of them continue with `taxonomy_search` and end in `request`, `status`, `download` or `download_status`. The fifth, `atportal_user_profile`, is the only one outside that group. Olu should take care to log `atportal_taxonomy_search_status` and `atportal_taxonomy_search_download_status` as separate entries, since D&B Digital Audiences lists them as two different tools.